**`cma-dispatcher` and nonce storage**

`cma-dispatcher`, the pod that hands out work in self-hosted Claude Managed Agents sandboxes, keeps its nonces in memory only. A nonce is the random value, made for a single sandbox, that the sandbox uses to prove its identity on the GKE add-on. After the dispatcher restarts, it accepts none of the nonces issued earlier. Each sandbox that already exists is either given a new nonce or replaced before the dispatcher hands it work.